Olivia's list of Claude Code sessions has grown to dozens of entries from a semester of thesis scripts. She wants to clear out the clutter but hesitates, afraid of losing a conversation in which Claude explained her statistics code.

The command for tidying is `claude rm`, and it doesn't destroy the conversation. Claude Code 2.1.323 (November 12, 2026) changed the wording of `claude rm` and of the agents view to say that a session is removed from the list, not deleted. The help for `claude rm` says that the conversation is kept and that `claude --resume` lists it.

Olivia removes the old sessions, and when she needs the statistics conversation again she looks for it with:

```bash
claude --resume
```

The same fact matters for someone with the opposite goal: `claude rm` is not a way to erase a conversation.